**Q: Sandbox domain allowlists: typed in the Python Agent SDK, or only in TypeScript?**

They are typed in Python as well. Version 0.1.71 of the Claude Agent SDK for Python added four fields to `SandboxNetworkConfig`, the type for sandbox network configuration: `allowedDomains`, `deniedDomains`, `allowManagedDomainsOnly` and `allowMachLookup`.

The change brought parity with the TypeScript schema and let Python users configure network allowlists with proper type hints. The field names are camelCase even in Python, so write `allowedDomains` and `deniedDomains` exactly as shown. If your type checker doesn't recognize these fields, confirm that you are running 0.1.71 or later.